**What `az keyvault key set-attributes` changes on a Claude CMEK key**

Run in the Azure CLI or Cloud Shell, `az keyvault key set-attributes` readies an existing Azure Key Vault key for use as Claude's customer-managed encryption key (CMEK).

```bash
az keyvault key set-attributes \
  --vault-name <your-vault-name> \
  --name <your-key-name> \
  --ops wrapKey unwrapKey \
  --tags anthropic-org-<ORGANIZATION_UUID>=true
```

It has two effects. The key becomes limited to `wrapKey` and `unwrapKey`. The current version's tags are replaced by whatever `--tags` contains, so write out every tag you still want as `name=value`. `<ORGANIZATION_UUID>` is the Anthropic organization ID in lowercase.